A backend engineer at a catering company passes Claude's tool arguments directly into his storage function. He wants them checked first, with fallbacks when optional fields are missing.

The Claude Cookbook's Pydantic tool use recipe (April 12, 2024; Python SDK, `claude-opus-5-5`) puts validation in the function that handles the Claude API tool call:

```python
class Author(BaseModel):
    name: str
    email: EmailStr

class Note(BaseModel):
    note: str
    author: Author
    tags: list[str] | None = None
    priority: int = Field(ge=1, le=5, default=3)
    is_public: bool = False

class SaveNoteResponse(BaseModel):
    success: bool
    message: str

def process_tool_call(tool_name, tool_input):
    if tool_name == "save_note":
        note = Note(
            note=tool_input["note"],
            author=Author(name=tool_input["author"]["name"], email=tool_input["author"]["email"]),
            priority=tool_input.get("priority", 3),
            is_public=tool_input.get("is_public", False),
        )
        save_note(note.note, note.author.model_dump(), note.priority, note.is_public)
        return SaveNoteResponse(success=True, message="Note saved successfully!")
```

Building `Note` and `Author` validates the input before `save_note`, the developer's own saving function, runs. A missing priority becomes 3 and a missing `is_public` becomes False. `model_dump()` supplies the author as the dictionary that `save_note` expects.